Some repositories already keep their written instructions under a name other than CLAUDE.md. A team adopting Claude Code on such a repository may wonder whether those instructions can serve as the project's persistent context. For one particular file name, they can: Claude Code is able to take project instructions from a repository's `AGENTS.md` files, reading them as a substitute for CLAUDE.md.